`.putHeader(...)` takes a header name and a value in the `AnthropicOkHttpClient.builder()` chain of the Anthropic Java SDK. For a Claude API key that is not tied to a single workspace, the name is `anthropic-workspace-id` and the value is the workspace id, which starts with `wrkspc_`. The header is set on the client, before `.build()` is called.

```java
AnthropicClient client = AnthropicOkHttpClient.builder()
    .fromEnv()
    .putHeader("anthropic-workspace-id", "wrkspc_...")
    .build();
```